A newly hired privacy manager at a hospital is told that someone "took care of the HIPAA thing" for Claude Enterprise months ago. Nobody can find an email that proves it.

The confirmation is in organization settings. Under Data and privacy, the HIPAA Compliance section shows a checkmark once HIPAA is enabled, confirming that the organization has been configured to process protected health information (PHI) through Claude in accordance with HIPAA. If the checkmark is absent, the organization isn't enabled. The checkmark doesn't answer every coverage question, though. Enabling HIPAA alone doesn't bring Claude Code or Cowork under the Business Associate Agreement (BAA); for that, the Primary Owner must also apply the HIPAA configuration to Claude Code (local mode) and Cowork (local mode).